**Which action type enrolls the end-user behind a profile?**

I tried to guess the value for `action` on the Claude API's action URL call and was about to send a plain string like "enroll". What is the correct shape?

**Answer:** Send an object, and use the exact type name. The action type documented for the Create Action URL endpoint (`POST /v1/user_profiles/{user_profile_id}/action_urls`) is `UserProfileEnrollEndUserAction`, whose `type` field is `"enroll_end_user"`. The request body is:

```json
{"action": {"type": "enroll_end_user"}}
```

This action means that the end-user represented by the user profile enrolls in a program. The endpoint responds with a link that sends that end customer to the Verification Portal.